**My engineers are nervous. When we go from the local-mode HIPAA configuration to the unified one, do they lose their local sessions or the Code tab?**

The move itself doesn't delete local work, although the cleanup that already runs on members' computers carries on. When a Claude Enterprise organization goes from the Claude Code and Cowork (local mode) HIPAA configuration to the unified HIPAA configuration, these stay as you set them: Cowork (local mode), the Code tab in Claude Desktop, code execution, Skills, and Claude in Chrome.

Four features become newly covered: unified Claude (chat and Cowork in one experience), cloud sessions, cloud scheduled tasks, and Remote Control. All four start off, and members get them only when an Owner turns them on.